The `defer` attribute on a script tag is the cause that the Zoom plugin's Virtual Agent troubleshooting guide names for a script that loads inconsistently. According to the guide, which ships with the Zoom plugin for Claude, `defer` can break execution order in certain third-party-link flows. Its suggested fix is either to remove `defer` or to use `async`, with the choice based on the page lifecycle.